Nadia, a systems administrator, turned on the company-wide block against loading plugins, agents and MCP servers through startup flags. A week later she sees a developer using an MCP server she never reviewed, and she wonders if the policy failed to deploy.

It may be working exactly as designed. The managed Claude Code setting `disableSideloadFlags` (v2.1.193 or later) rejects the `--plugin-dir`, `--plugin-url`, `--agents` and `--mcp-config` flags. It leaves two other routes open: users can still add servers with the `claude mcp add` command or with a `.mcp.json` file.

For control over individual servers, Nadia should set `allowedMcpServers` as well, the allowlist of MCP servers that users can add. That key can go in any settings file, including the managed settings she already deploys.